Nayid Orozco, AI Solutions and Delivery Manager at the humanitarian organization Prosper Global, told Anthropic that AI does more in humanitarian work than help teams do existing tasks a bit faster. In Orozco's words, AI "lets us do things we simply could not do before or were never going to be resourced to do." One example Orozco gave was synthesizing and drawing insight from large bodies of evidence and learning, which helps Prosper Global take a real step toward being a learning organization.